A seller of camping gear notices that a buyer's review calls his tent the driest he has ever slept in, and he wonders whether an assistant rewriting the product page will lift that praise into the sales copy. Under the catalog-listings skill of the merchant agent, in Anthropic's anthropics/commerce-agents repository, it should not.

The skill treats review snippets, the excerpts of buyer reviews held in a listing's record, as evidence about the item. Its rule is that "a line of review praise stays a review line and does not become a claim in the description." Claude reads the snippets when it fetches the record with `get_listing`, but the buyer's compliment remains the buyer's. It is not restated in the tent's description as something the shop itself asserts.